**What permissions should the cloud admin grant?**

A ticket lands on Olumide's desk: the platform team wants its coding sessions to call models in the company's cloud account. His usual shortcut, a broad administrator role, grants far more than the job takes. The sessions belong to Claude Code self-hosted environments (public beta on Team and Enterprise plans), which can send model requests to Amazon Bedrock or Google Cloud's Agent Platform (formerly Vertex AI).

For Amazon Bedrock, he submits use case details, then creates an IAM policy that limits `bedrock:InvokeModel` and `bedrock:InvokeModelWithResponseStream` to the inference profiles the sessions use and the foundation models behind those profiles.

For Agent Platform, he would enable the API, request model access, and create a custom role containing only `aiplatform.endpoints.predict`.

He attaches the policy or role to an identity that can do nothing else, because code running in a session can read and use the credential.